Screenshot, mouse and keyboard control of a desktop isn't limited to Opus, Fable and Mythos models. On the Haiku side, `claude-haiku-4-5-20251001` and `claude-haiku-5-5` can do it. Among Sonnet models, the options are `claude-sonnet-4-6`, `claude-sonnet-5`, `claude-sonnet-5-5` and `claude-sonnet-5-6`. The capability comes from Claude's computer use tool, and since tool versions differ by model, check which version the chosen model accepts.